At 3 a.m., an on-call bot built on the Claude API pulls server logs, then deploy history, then metrics, through functions that the team wrote. Between steps, the developer's code reconstructs Claude's last message by hand, copying the reasoning text into a fresh block. The second request fails:

```text
messages.{i}.content.{j}.thinking.signature: Field required
```

Claude's thinking, the reasoning that it does before acting, works inside a tool-use loop, in which Claude calls a tool, the application returns the result, and the exchange repeats. As that loop continues, the application sends the thinking blocks back to Claude.

A thinking block can't be written by hand, because it needs the signature from the original response. Append each assistant turn to `messages` unchanged, including `redacted_thinking` blocks and empty blocks that have a signature. Keep them in the assistant message, since a thinking block in a `user` message also returns a 400 error.